As AI takes on routine work, an educator faces three practical questions about students. Certain human skills grow more crucial and need to be named, collaboration between people and AI has places where it adds the most value, and working well with AI in a discipline calls for new competencies. Educators take up all three in a conversation with Claude during the Claude Academy exercise "Exploring AI's Impact on Your Curriculum", part of the course on teaching AI Fluency.